**Q: Is everything that comes off the Managed Agents self-hosted work queue a session? My dispatcher starts a container for every item.**

Don't assume so. When your orchestrator launches containers directly from the Claude Managed Agents work poller, it must inspect `work.data.type` and skip anything other than `"session"`. In Python:

```python
async for work in client.beta.environments.work.poller(
    environment_id=environment_id,
    environment_key=environment_key,
    auto_stop=False,
):
    if work.data.type != "session":
        continue
    # launch a fresh container for this session here
```

The filter is unnecessary in a loop that passes each item straight to the SDK worker's `handle_item()`, because that method, which services one claimed item, performs the check itself.